**Learning MCP tools, resources, prompts and clients**

To learn how tools, resources and prompts are defined with MCP (Model Context Protocol), a developer can take lessons on Claude Academy that treat each of the three. The client side is covered too: MCP clients, implementing a client, accessing resources, and using prompts in the client. One further lesson deals with the server inspector. They all sit in the "Model Context Protocol" module of the course "Building with the Claude API".